Skills in the Claude Agent SDK are markdown files that supply an agent with specialized knowledge and with workflows it can invoke. They load on demand. At startup the agent receives only each skill's description, and it loads the full content when the skill becomes relevant. This sets skills apart from `CLAUDE.md`, the project instructions file, which loads in every session.